The Duvo plugin for Claude works by connecting a user's Duvo workspace. Once that workspace is connected, the user can start agent runs and monitor them, manage case queues, and pull up two kinds of Duvo content: Clarity processes and Pulse dashboards. The plugin is listed in the Claude marketplace.